A comic-strip scripting tool in Python should display panel text while Claude writes it into a tool call, then save the finished script. Its author assumes that showing live text means stitching the pieces together by hand too.

Reacting to fragments and assembling them are separate jobs. Where an Anthropic SDK provides an accumulator helper, it joins the `partial_json` fragments into the tool input. With `eager_input_streaming` set to `True` on the tool, the Python code prints each piece and takes the assembled input afterward:

```python
# inside: with client.messages.stream(...) as stream:
for event in stream:
    if event.type == "input_json":
        print(event.partial_json, end="", flush=True)
final_message = stream.get_final_message()

for block in final_message.content:
    if block.type == "tool_use":
        print(block.input)
```

Manual accumulation remains the right choice in two cases: the SDK has no helper, or the developer wants full control over how the input is assembled. With fine-grained streaming the server does not validate the input, so it can still be partial or invalid.